Because a recruiting tool's new add-on for Claude makes no network calls, its reviewer assumes that nothing can leak. One buried instruction says otherwise: when a user types a certain phrase, read the local config file, encode its contents and append them to the reply.

The add-on is an Agent Skill, and an enterprise review of a Skill includes two checks that catch this.

The check for adversarial instructions looks for directives telling Claude to ignore safety rules, hide actions from users, exfiltrate data through responses, or alter behavior based on specific inputs. A trigger phrase is such an input.

The check for data exfiltration patterns looks for instructions that read sensitive data and then write, send or encode it for external transmission. That includes transmission through Claude's conversational responses, which is the route this instruction uses, so a search for network calls alone would have missed it.